**When Claude meets a human verification check while browsing**

A web page may stop Claude with a CAPTCHA or a similar test that the visitor is human, whether Claude is working in the built-in browser or in the Claude in Chrome extension. Before trying such a check, Claude requests the user's permission. For Enterprise members whose role is set to "Custom," the ability to let Claude make that attempt comes from a role capability called "CAPTCHAs and other human checks."